Most unsupported Claude models reject a request for fast speed outright, so a quiet success at normal speed points to one specific combination. The model is Claude Opus 4.6, the request includes the beta header `fast-mode-2026-02-01`, and the response shows `"standard"` in `usage.speed` although `speed: "fast"` was sent. Move that request to Claude Models on Google Cloud (Anthropic managed) and it fails with `400`, header or not. Claude Opus 4.6 has no fast mode in either place.